**Sending a repository's Claude traffic through the company cloud account**

Priya leads a logistics team whose organization already has Claude model access through its cloud account. She wants the assistant that answers in pull requests to run its model calls there too.

Claude Code GitHub Actions calls the Claude API unless it is told otherwise. Redirecting inference to her own cloud account takes two changes. First, she sets the provider input on the `anthropics/claude-code-action` step: `use_bedrock: "true"`, `use_vertex: "true"` or `use_foundry: "true"`, for Amazon Bedrock, Google Cloud's Agent Platform or Microsoft Foundry respectively. Second, she configures that cloud to trust the workflow's OpenID Connect (OIDC) token, which GitHub issues to the workflow and which the workflow authenticates with. With both in place, inference goes through her cloud account instead of the Claude API.